**I've been reading about Delivery Hero's Herogen agent, and I got the impression it was the company's whole plan for Claude. Is that right?**

No, there was a second effort. Beyond Herogen, Delivery Hero's autonomous software delivery agent, Vice President of Platform Rodrigue Schäfer was building a dedicated team to provide a Claude-based tool stack fitted to Delivery Hero's internal infrastructure. The Claude customer story on Delivery Hero says this stack would come with built-in context for connecting to three things: the company's payment APIs, its order APIs, and its proprietary infrastructure definitions. The story described the team as being built and the tool stack as something it would provide in the future.